To give colleagues in the same organization access to a Claude project, a user needs a Team or Enterprise plan, an admin who has not turned off project sharing, and a classic project, since projects in the new version (beta) cannot be shared. A whole group can be invited at once by copying and pasting their email addresses, while individuals can be entered by name or email. All of this begins by opening the project and clicking "Share project" beside its name.